Arjun opens one of his background Claude Code sessions and sees Claude halfway through a response heading in the wrong direction. His hand goes to `Ctrl+C`, then hesitates: will that halt the response, or just throw him out of the conversation while Claude carries on?

It halts the response. While you're attached to a background session, for instance one opened from agent view (`claude agents`, in research preview), `Ctrl+C` keeps its standard interrupt behavior. It cancels a running response, or a running `!` shell command, rather than detaching. Arjun can press it once, then type a corrected instruction.

When he later wants to leave, `Ctrl+C` can do that too, under one condition: pressing it twice on an empty prompt detaches him from the session, which continues running in the background.